**Linking an incident across parts of a report**

A report about a cross-discipline group might mention one 2023 incident under Software Engineering and again under Cybersecurity Analysis. Once the report is split into chunks for search, the software engineering chunk shows neither the report's subject nor that cross-reference. A snippet requested from Claude could supply both details, stating which report the chunk comes from and noting that the same incident ID turns up under Cybersecurity Analysis. Adding such snippets to chunks before indexing is known as contextual retrieval.